**Which terms apply to the Claude Agent SDK, and do they change once I sell something built on it to my own customers?**

Anthropic's Commercial Terms of Service govern use of the Claude Agent SDK, and they continue to apply when the SDK powers products and services that you make available to your customers and end users. One exception exists: a specific component or dependency may come under a different license, and where it does, that component's LICENSE file says so and the different license applies to that extent. It is therefore worth reading the LICENSE files of the components you depend on. The terms themselves are published at https://www.anthropic.com/legal/commercial-terms.